**Q: Which Claude models did JAKALA's agents run on? One for everything, or a mix?**

A mix of three, split by type of task. At the time of Anthropic's case study, JAKALA, the Milan-headquartered data and AI company, ran a network of production agents built on the Claude Agent SDK and assigned models as follows:

- Claude Opus 4.6 handled the most demanding analytical work.
- Claude Sonnet 4.6 was the default for agentic workflows.
- Claude Haiku 4.5 covered high-volume, latency-sensitive steps.

These agents make up what JAKALA's deployment calls for in production, alongside a separate productivity layer in which employees use Claude Enterprise.